**How server-side compaction treats older turns**

Server-side compaction on the Claude API (beta) fires the same way tool use clearing does: once accumulated results push the history over its token trigger. The two differ in what happens next. Tool use clearing, a context editing edit, removes older tool results. Compaction summarizes the older turns instead of dropping them, so the model keeps a compressed account of work already completed, such as the insurance claims it has decided.